A brand designer at a logistics company messages Tom, an owner of the company's Claude Enterprise organization. She wants Claude to reuse the company's colors and fonts in every deck, but she can't get started, though a freelancer friend on a Pro plan could do so right away.

The difference is the plan's default. Design systems, which store a brand's colors, typography, components, and layout patterns for Claude to apply, are in beta on Pro, Max, Team, and Enterprise plans. Pro, Max, and Team have them on by default. Enterprise keeps them off until an owner enables them.

Tom's fix is to open Organization settings > Artifacts and turn on Design systems. He should also know that this switch isn't the one for standalone Claude Design at claude.ai/design, which has a separate setting of its own.